Elevator technicians consult a troubleshooting agent between repair steps, sometimes every minute and sometimes after a half-hour break. The app's developer wants to know how those pauses affect token cost. In Claude Managed Agents (beta), prompt cache entries have a default TTL (time to live) of 5 minutes. Back-to-back turns inside that window benefit from cache reads, which reduce per-token cost, while a half-hour break falls outside it. The price of a cache read differs by model.

The session's `usage` shows the activity. `cache_creation` is an object that divides cache-creation tokens by lifetime:

```json
"cache_creation": {
  "ephemeral_5m_input_tokens": 2000,
  "ephemeral_1h_input_tokens": 0
}
```

The first field covers the 5-minute lifetime and the second the 1-hour lifetime. Tokens read back from the cache are reported separately, in `cache_read_input_tokens`.